`IDENTITY_ENDPOINT` is the environment variable holding the managed identity token URL on Azure App Service, Functions and Container Apps. A GET to it returns, in the JSON field `access_token`, the Microsoft Entra token that a workload exchanges for Claude API access. Send the header `X-IDENTITY-HEADER` with the value of `IDENTITY_HEADER`, plus `api-version=2019-08-01` and `resource=api://<APP_ID>`, where `<APP_ID>` is the audience app registration's client ID. In Python:

```python
import os

import requests

response = requests.get(
    os.environ["IDENTITY_ENDPOINT"],
    headers={"X-IDENTITY-HEADER": os.environ["IDENTITY_HEADER"]},
    params={"api-version": "2019-08-01", "resource": "api://<APP_ID>"},
    timeout=5,
)
response.raise_for_status()
token = response.json()["access_token"]
```